While drafting a helper function to fetch documents from Claude projects, Tomasz gave it two arguments, one for the project and one for the document. His spreadsheet of inputs only has document identifiers, so he assumes he must look up each parent project first.

That lookup is unnecessary for the Compliance API's Get project document content endpoint. Its path is `GET /v1/compliance/apps/projects/documents/{document_id}`, and the sole path parameter is `document_id`, a string. No project ID appears anywhere in the path.

The value is the document's tagged ID, the form of identifier seen in the example `claude_proj_doc_abc123`. With that sample value, the full URL would be:

```
https://api.anthropic.com/v1/compliance/apps/projects/documents/claude_proj_doc_abc123
```

Tomasz can drop the project argument and build the URL from the document's tagged ID alone.